**Q: Our service runs on Google Cloud with an attached service account and has no project variables at all. Can the TypeScript client for Claude Models on Google Cloud (Anthropic managed) still find a project?**

Possibly. The SDK clients for this Anthropic-operated platform, currently in beta, check three places in order. `ANTHROPIC_GOOGLE_CLOUD_PROJECT` comes first and `GOOGLE_CLOUD_PROJECT` second. When both are missing, the client falls back to whatever project Application Default Credentials (ADC, Google's standard credential lookup) reports. That last step only yields a value when the credential type carries a project. Setting `ANTHROPIC_GOOGLE_CLOUD_PROJECT` removes the dependence on the credential:

```bash
export ANTHROPIC_GOOGLE_CLOUD_PROJECT="my-project"
```

`new AnthropicGoogleCloud()` from `@anthropic-ai/google-cloud-sdk` then uses that project.